`include_system_cas` and `ca_file` are proxy settings of a Claude Enterprise MCP tunnel stack that come into play when a route points to an `https://` address. A route is a name paired with the internal URL of a server, in the form `scheme://host:port`. For an `https://` URL, the route entry alone isn't enough: the proxy (`mcp-proxy`) also needs one of the two settings, either `include_system_cas` or a `ca_file` that is mounted.